**Coming to Ruby from another language. I was about to type `system:` to give Claude its instructions, but every sample has a trailing underscore. Which is right?**

Use `system_:`. The Anthropic Ruby SDK adds the trailing underscore on purpose, because Ruby already has a built-in method called `Kernel#system`, and the SDK avoids shadowing it. The argument still carries the system prompt, meaning the standing instructions for Claude, and it takes an array of text blocks:

```ruby
message = client.messages.create(
  model: :"claude-opus-5-6",
  max_tokens: 16000,
  system_: [
    { type: "text", text: "Answer in two sentences." }
  ],
  messages: [{ role: "user", content: "What is the capital of France?" }]
)
```